In the happy-path example of the lead-triage skill from Anthropic's Small Business plugin, the recommended step follows from what each sample lead did. Sarah Chen replied asking about API limits, so the advice is to open with that question and offer a 20-minute demo. Marcus Webb, a good fit, visited the pricing page twice without answering outreach, so he gets a softer touch: a case study instead of another demo ask. Priya Nair only opened the intro email and is approaching stale, so she gets one more value-add touch, an ROI one-pager, before being deprioritized.